**What is the Granola plugin in the Claude Marketplace, and what would I use it for?**

Granola is a meeting-notes product that its Claude Marketplace listing (claude.com/marketplace/plugins/granola) calls "the AI notepad for meetings." Adding the plugin to Claude lets you ask about the notes, transcripts and meeting context you keep in Granola. In practice, you put a question to Claude about something that came up in a meeting, and Claude looks in your Granola material for the answer. The listing says Claude cites the meetings an answer came from. Transcripts and full meeting history need a Granola Business or Enterprise plan.